Microsoft's Azure SQL Developer plugin, according to its listing in the Claude plugin marketplace, teaches an agent seven things: to run the engine, connect, migrate, scaffold, build RAG, wire CI, and go local-to-cloud. The engine in question is the Azure SQL Database engine, which Azure SQL Developer runs locally in a container. RAG stands for retrieval-augmented generation, and CI stands for continuous integration.